**Q: If someone uses bypass permissions mode in Claude Desktop 3P, does anything still check Claude's clicks and typing in the built-in browser? I assumed the app would at least ask the user.**

In Claude Desktop on third-party (3P) 20.24353.0 or later, it does neither. Where Auto mode is available, its safety classifier reviews actions such as clicks, drags, and typing on a site and can block them. In bypass permissions mode, those actions run without a review, and the app doesn't ask for the user's approval in place of the review, even where Auto mode is turned off.

Earlier versions stop reviewing these actions when Claude Code's built-in safety check ends. To remove bypass permissions mode, set `disableBypassPermissionsMode` to `true`.